The team behind a recipe-planning app restricted their agent's stored key to `api.notion.com` and assumed this also kept the key out of request bodies. A reviewer asks whether one setting really covers both concerns.

It does not. In the Claude Managed Agents beta, a vault's `environment_variable` credential lives in the sandbox as an opaque placeholder that is replaced with the real secret on outbound requests. Two independent settings govern the replacement. `allowed_hosts`, inside `networking`, answers "for which hosts?" while `injection_location` answers "in which parts of the request?" through its `header` and `body` booleans.

To limit both, the team sets both inside the credential's `auth`:

```json
{
  "networking": {"type": "limited", "allowed_hosts": ["api.notion.com"]},
  "injection_location": {"header": true}
}
```

On create, this yields substitution only for that host and only in header values.